**Q: Three failed Compliance API requests in one afternoon: a 401, a 403 and a 404. Could all three trace back to the key?**

Yes, and each status points to a different fault.

- **401:** the request carried a Compliance Access Key (`sk-ant-api01-...`) or an Admin API key (`sk-ant-admin01-...`), but that key didn't authenticate. It is invalid, deactivated or expired.
- **403:** the key is valid, but it holds no scope (permission) that the endpoint accepts.
- **404 (Request not authenticated):** the request carried no key, or a key of another type.

The 404 rule covers every Compliance API endpoint except organization settings and Security posture. A 404 can also have nothing to do with the key: a message that names a resource usually means the resource was deleted or never existed.